`settings` is the object that holds a workspace's Claude Tag configuration in a List Slack Workspaces response (`GET /v1/organizations/claude_tag/slack_workspaces`, a beta Claude API method). In the example response, `enabled` is a boolean, while `environment_id`, `instructions` and `model` are strings. `guest_policy` and `reply_mode` are objects with a `type`.

```json
"settings": {
  "enabled": true,
  "environment_id": "environment_id",
  "guest_policy": {
    "type": "allow"
  },
  "instructions": "instructions",
  "model": "model",
  "reply_mode": {
    "type": "automatic"
  }
}
```